**`input_transformations` in a `drop_block` test session**

`input_transformations` is what to log when hunting for edits that an agent harness makes to earlier turns of a Claude Fable 5.1 conversation. It is used together with a Claude API setting that drops thinking blocks whose preceding content has changed. Configure a test session as follows, run it, and record `input_transformations`:

```text
Beta header: thinking-binding-controls-2026-08-01
Setting:     thinking.block_binding.prefix_mismatch_behavior = "drop_block"
```

The setting works only when that beta header is present.